The support team lead at a software shop asked an engineer to post ticket summaries into Zoom Team Chat as formatted message cards, yet the cards do not appear as designed. The engineer turns to the error-codes reference in the team-chat skill of the Zoom plugin, a partner-built Claude plugin in the anthropics/knowledge-work-plugins GitHub repository.

Under message rendering issues, that reference names two common causes for a card not rendering. One is an invalid JSON payload, meaning the JSON data sent to describe the card is not valid. The other is unsupported component types, meaning the card uses a kind of element that is not supported. So the engineer has two checks to run: validate that the payload is correct JSON, and review each component in the card to confirm that its type is a supported one.